TypeScript LSP is a plugin listed in the Claude plugin marketplace on claude.com. Its listing describes it as a "TypeScript/JavaScript language server for enhanced code intelligence." The plugin brings language server capabilities to Claude Code for TypeScript and JavaScript development. The language server is a component that runs in the background and analyzes code in real time, supporting features such as go-to-definition and find references.